A developer's recipe-planning app runs on Claude Opus 5 and continues chats that were first produced under a former vendor's account. She looks at the models supporting preserved thinking, the feature that determines which returned thinking blocks (reasoning from earlier turns) a model can use. Claude Opus 5 is absent, so she concludes that the vendor's account status can't affect her.

That conclusion is wrong, because two separate lists are involved. Claude Opus 5 is not among the models with preserved thinking, yet it is covered by the account rule: for requests to Claude Opus 5, the Claude API can drop a thinking block that another account produced if that account is no longer in good standing.

Her app needs no error path for this case, since the request doesn't fail. She should expect Claude Opus 5 to answer without that block's reasoning when a drop occurs.